The Peec AI plugin in the Claude marketplace, whose listing describes it as analyzing a brand's visibility across LLMs (large language models), provides eight tools. Its listing gives them in this order:

- `list_projects`
- `list_brands`
- `list_prompts`
- `list_topics`
- `list_tags`
- `get_brand_report`
- `get_domain_report`
- `get_url_report`

These eight names make up the tool list shown for Peec AI on claude.com.